An IT manager at an insurance company is deciding whether to give an AI assistant to a small pilot team on desktop computers or to every employee on every device they carry. He looks for a financial firm that chose the broad route.

Norwegian Bank Investment Management (NBIM), which manages Norway's sovereign wealth fund, is such a firm. Anthropic's financial services guide to building autonomous AI agents reports that NBIM deployed Claude for Enterprise to all 700 of its employees, on laptops, phones and tablets. The wide access was one piece of a multi-layered AI strategy with two centers: organizational change management and technical integration. For the manager, the relevant detail is that NBIM treated the rollout as a matter of changing how people work as well as installing software, and that no employee was left out of it.